**Q: If I type an absolute path like `/tmp/notes.md` in the middle of a Claude Code prompt, will the command suggestions get in my way?**

They won't linger. Claude Code does offer command completion partway through a prompt, when you type `/` after a space followed by some letters, but the matching is strict. A command counts as a match only if its name starts with the letters you typed.

Because of that rule, a file path such as `/tmp/notes.md` does not keep a suggestion list open. By contrast, typing `run the tests, then /com` matches the commands whose names start with `com`, which is the situation the feature is designed for.